**Two panes in my terminal UI: reasoning left, answer right**

*Ruby app calling Claude Opus 5.6 with thinking. How do I tell which part of the response belongs in which pane?*

Branch on each content block's type. With thinking active, the Anthropic Ruby SDK puts the model's reasoning in blocks of type `:thinking` and the answer in blocks of type `:text`. Each kind has its own reader: `block.thinking` and `block.text`.

```ruby
message = client.messages.create(
  model: :"claude-opus-5-6",
  max_tokens: 16000,
  thinking: { type: "adaptive" },
  messages: [{ role: "user", content: "Solve: 27 * 453" }]
)

reasoning, answer = [], []
message.content.each do |block|
  case block.type
  when :thinking then reasoning << block.thinking
  when :text then answer << block.text
  end
end
```

The `when` values are Symbols, because `.type` is a Symbol. Calling `.text` on a thinking block raises NoMethodError.